"20/20 rows CONFIRMED, 0 refuted" is the headline result in the audit notes preserved from the toml 0.10.2 Python-to-TypeScript migration run. Every inventory row was upheld, and the fixes that followed were, in the notes' words, "applied to evidence quality, not types". The tally comes from skeptic round 1 of the inventory audit, recorded in `examples/run1-toml/audit-notes.md` in Anthropic's GitHub repository anthropics/code-migration-kit-with-claude-code.